**Roadmap: ClassDojo's Claude Work, From Reported Results to Long-Term Aim**

Anthropic's case study on the education company ClassDojo describes its use of Claude at several stages, from features already producing results to goals it was still working toward.

**Stage 1: Results already reported.** Teachers in 90% of US elementary schools save hours each week with ClassDojo and Claude, according to the case study. The savings come in instructional content, behavior management and administrative work. The photo-based roster import is one example: a teacher photographs a roster or a whole school directory, Claude-powered AI interprets the varying data structures, and existing records are matched and updated. A job of 20-30 minutes shrinks to seconds, and ClassDojo has watched teachers build a half-dozen full classes in under two minutes.

**Stage 2: Initiatives in expansion.** Three were listed as future innovations. Dojo Sparks is an AI reading tutor. Enhanced Dojo Tutor brings hybrid AI-human tutoring capabilities. Diagnostic Helper is meant for personalized academic assessment.

**Stage 3: A role ClassDojo foresees.** The company sees Claude helping to break down language barriers with real-time translation and with resources in families' native languages. The case study treats the need as critical because one in five US families don't speak English at home.

**Stage 4: The long-term aim.** ClassDojo envisions AI closing opportunity gaps and making high-quality learning accessible to all. Its mission, which it is working to fulfill through its work with Anthropic, is "to give every child on Earth an education they love."